**Which commands are worth sending to the background**

Lena is writing onboarding notes for junior engineers on her platform team. Several of them sit idle while Claude Code installs dependencies or starts a local server, and she wants a short list of commands that shouldn't hold up a session.

Background Bash commands in Claude Code run asynchronously, so Claude Code can take new prompts while they execute. The commands commonly backgrounded fall into five groups:

- Build tools, such as webpack, vite and make
- Package managers, such as npm, yarn and pnpm
- Test runners, such as jest and pytest
- Development servers
- Long-running processes, such as docker and terraform

Her notes can tell engineers to ask Claude Code to run any of these in the background, or to press `Ctrl+B` on one that is already running. Those working in tmux press `Ctrl+B` twice.